**Meaning of the non-`found` label types**

*New to the Claude Compliance API. Some files come back with `unreadable`, `not_applicable`, or `not_checked` under `purview_sensitivity_labels.type`. How do they differ, and what if I see something else?*

That field reports whether Anthropic read the file's Microsoft Purview sensitivity labels, a beta feature for Claude Enterprise organizations.

- `unreadable`: Anthropic couldn't read a label. A damaged, password-protected, or older-format Office file can cause this.
- `not_applicable`: the file is of a kind Anthropic doesn't read labels from, such as an image.
- `not_checked`: the labels weren't read, as happens with files larger than 30 MiB, or the read didn't finish.

The fourth known value, `found`, comes with the list of labels. If a response has any `type` outside those four, handle it the same way as `not_checked`.